The treasurer of a neighborhood association asked Claude to compare three roofing bids and found the answer thin. She is unsure whether to pick a bigger model or try something else first.

Anthropic's November 12, 2026 article gives an order of steps that applies whichever Claude model is selected. First, try a higher effort setting; effort controls how long the model thinks. To change it, click the model name next to the send button and choose Effort. Second, move up a model if Claude had the context, clearly tried, and still got it wrong.

So the treasurer would rerun the comparison at higher effort. If all three bids were in front of Claude and the more careful attempt was still wrong, she would step up, for example from Claude Sonnet 5.5 to Claude Opus 5.5.